Marisol tutors high school chemistry and uses Claude on a free account. She keeps pasting the same syllabus into new chats and assumes that a separate workspace for each class is something only paying customers get.

Projects in Claude cover this need, and they are open to all users, free accounts included. In a classic project, uploaded documents and saved instructions apply to every chat inside it, so one project per class would hold each syllabus in one place.

The free plan has a cap: a free user can create a maximum of five projects. Marisol teaches four classes, so she fits with one to spare. She starts at claude.ai/projects and clicks "+ New Project" in the upper right corner for each class.